**Empty or unmatched CA fingerprint output**

Empty fingerprint output, or a fingerprint that an Owner (Owner or Primary Owner) can't locate under **Certificates**, is a warning sign on any install that has ever connected to a Claude Enterprise MCP tunnel. In either case the old certificate authority (CA) goes on the in-use list, using its fingerprint from your records. If this case or another still-served-CA case applies and no record exists, revoke nothing and contact your Anthropic account team. These instructions reach research preview tunnels only on release 3.0.0 or later.